Setting up a Claude for Government organization does not have to be finished in one sitting. An owner who needs to stop partway through the organization setup wizard can exit from whichever step they are on and come back at a time of their choosing, through the setup banner that the organization admin portal shows while setup is incomplete. The option that leaves the wizard is labeled **Continue later**.